The deal is signed, and a partner wants the engagement off her list of open work while keeping its files readable. The matter-workspace skill in the AI Governance plugin (ai-governance-legal, part of Anthropic's claude-for-legal repository) handles this with its `close` subcommand, followed by the slug, the matter folder's short name:

```
/ai-governance-legal:matter-workspace close acme-msa-2026
```

The skill instructs Claude to confirm that `matters/<slug>/` exists, then append a "Closed" entry with today's date to `matters/<slug>/history.md`, the matter's event log. Next, the folder moves from `matters/<slug>/` to `matters/_archived/<slug>/`, where it remains readable but not active. If the closed matter was the active one, Claude also sets the `Active matter:` line in the practice-level CLAUDE.md to `none — practice-level context only`. Closing archives the matter and never deletes it.